**Why a Claude Tag channel's reply mode differs from what the API wrote**

An integration stores how Claude should participate in a Slack channel, reads the channel later, and finds a different mode. In the beta Claude Tag API for Claude Enterprise organizations, this is expected when someone has picked another mode, either in Slack or in claude.ai, where the control is **How Claude participates**. The person's selection takes the place of the stored one, and Claude Tag read-only mode doesn't prevent it. The setting that behaves this way is `reply_mode`.